Two selections take you from an overview of agent risks to a suggested remedy in self-hosted Claude Managed Agents. Pick a risk from the list, where each row pairs a risk with an agent and the high-risk rows lead. Then pick a session to read what was found, the evidence for it, and the fix that is recommended. This list fills the **Risk detection** page once a risk detection check has ended.